A subagent is removed only once eval numbers show that whatever replaces it holds up: that is the rule behind Anthropic's approach to migrating multi-agent systems in its starter repository. One eval scores the system before and after every change, so the outcome is measured and a single loop is never presumed to be the winner. The repository that works this way is the single agent loop kit, anthropics/single-agent-loop-kit on GitHub.